# Decision Guide: Which Console Messages Matter in a Zoom Video SDK Web App

Three kinds of message can appear in the browser console of an app built on the Zoom Video SDK for Web. The Zoom plugin's reference in `anthropics/knowledge-work-plugins` treats each differently.

## A CORS error naming `log-external-gateway.zoom.us`: ignore it

```
Access to fetch at 'https://log-external-gateway.zoom.us/...' has been blocked by CORS policy
```

According to the reference, this error is harmless. The blocked requests are telemetry, and what blocks them is the pair of COOP/COEP headers (`Cross-Origin-Opener-Policy` and `Cross-Origin-Embedder-Policy`). SDK functionality is unaffected.

## "ZoomVideo is not defined" or "WebVideoSDK is not defined": fix it

Two causes are listed, each with its own remedy.

- If an ad blocker is blocking the `source.zoom.us` CDN, allowlist that domain in your environment. A mirror or self-hosted copy is an alternative when it is permitted and you can keep versions in sync.
- If an ES module loads before the SDK script, delay it with a `waitForSDK()` function. The reference's version of this helper polls until the `WebVideoSDK` global is defined and rejects after a timeout.

```javascript
await waitForSDK();
const ZoomVideo = WebVideoSDK.default;
const client = ZoomVideo.createClient();
```

## A "Poor network quality" warning: read the direction and level

This message is produced by the app's own listener on `network-quality-change`, the event that reports quality in real time. `payload.type` is `'uplink'` or `'downlink'`. `payload.level` runs from 0 to 5, and 5 is best. The plugin's example warns below level 2.

```javascript
client.on('network-quality-change', (payload) => {
  if (payload.level < 2) {
    console.warn(`Poor ${payload.type} network quality: ${payload.level}`);
  }
});
```